**With strict sandbox mode on in Claude Code, commands I type after `!` are sandboxed too, correct?**

That is mistaken for Claude Code 2.1.260. The release changed commands typed at the `!` bash-mode prompt so that they run outside the sandbox, and this holds even when strict sandbox mode is enabled. Strict sandbox mode is the configuration set by:

```
sandbox.allowUnsandboxedCommands: false
```

The behavior is like typing into your own terminal. Whatever you enter yourself at the `!` prompt is not confined by the sandbox, so don't count on strict mode to restrict those commands.